A legal operations analyst at a software company expected the weekly check of the AI policy to start by itself on Monday. Nothing ran.

The check is the sweep mode of the policy-monitor skill in the `ai-governance-legal` plugin (anthropics/claude-for-legal), which scans saved AI impact assessments, triage results and vendor reviews for policy drift. It is designed to recur, but scheduled execution requires a scheduled-tasks integration that is not bundled with the plugin. The analyst should set a recurring reminder in his own scheduler to run this weekly:

```
/ai-governance-legal:policy-monitor
```

One more step follows each run. The `Last policy sweep` and `gaps_found` fields in `## Outputs` of `~/.claude/plugins/config/claude-for-legal/ai-governance-legal/CLAUDE.md` are updated only once the human has acknowledged the sweep results. Until someone acknowledges them, those fields keep their earlier values.